# How to point an agent at files already in its sandbox (Claude Managed Agents on Amazon Bedrock, beta)

Some files are already inside the sandbox where a Claude Managed Agents session runs its built-in tools. To tell the agent about such a folder or file, add a `sandbox_path` entry to the `resources` array when you call Create Session (`POST /anthropic/v1/sessions`) on Amazon Bedrock.

1. **Enable the `read` tool on the agent.** A session with a `sandbox_path` resource requires it.
2. **Confirm the location yourself.** The service mounts nothing for this resource type and does not check that the path exists.
3. **Set `path`, which is required.** It is the absolute path of the folder or file, at most 1024 printable ASCII characters long. It cannot contain a ".." segment or a template variable.
4. **Add context if it helps.** `description` says what the path holds, in up to 1024 characters. `instructions` says how the agent should use it, in up to 4096 characters. Both are optional, and both go to the model as context.
5. **Mark a destination for results.** With `is_output` set to true, the model is told to put finished work at that path. The default is false, and null selects false too.

This excerpt of a request body declares one input folder and one output folder:

```json
{
  "resources": [
    {
      "type": "sandbox_path",
      "path": "/opt/reference/style-guides",
      "description": "House style guides in Markdown.",
      "instructions": "Check the relevant guide before drafting."
    },
    {
      "type": "sandbox_path",
      "path": "/mnt/workspace/drafts",
      "description": "Completed drafts.",
      "is_output": true
    }
  ]
}
```

The first entry omits `is_output`, so it is not presented as a place for finished work.